**Which Claude models discard old reasoning when the user speaks again?**

If every earlier thinking block vanishes from the context once the user types something new, the conversation is running on a model that retains only the current turn's reasoning. The trigger is any user message other than a tool result. Five models have this default: Claude Haiku 4.5 and, where a platform still serves them, Claude Sonnet 4.5, Claude Opus 4.1, Claude Opus 4 and Claude Sonnet 4. Models such as Claude Haiku 5.5 and Claude Opus 5.5 have the opposite default and keep thinking from all earlier turns.